A tutoring company's developer has built a Zoom App in which teachers pick lesson options before class, but the part of the app that opens during the meeting never sees those choices. She wants a worked example of getting data from one side to the other.

The Zoom plugin, in the partner-built folder of Anthropic's knowledge-work-plugins GitHub repository, has one. Its zoom-apps-sdk skill includes an example titled "App Instance Communication", stored at `partner-built/zoom-plugin/skills/zoom-apps-sdk/examples/app-communication.md`. It shows how to sync data between a Zoom App's main client instance and its meeting instance using two SDK calls, `connect()` and `postMessage()`:

```javascript
await zoomSdk.connect();
await zoomSdk.postMessage({
  payload: JSON.stringify({ type: 'greeting', data: 'Hello from this instance!' })
});
```

The example covers basic setup, a pattern for pre-meeting settings, a message protocol and a list of important notes.